**Checking my reading of the Bedrock agent schema in the Anthropic Terraform provider: if `server_tool_results` is unset, web_fetch can follow URLs that came out of both a web search and an earlier fetch?**

That reading is correct. The `anthropic_beta_bedrock_agent` data source, which describes a Managed Agents agent on Amazon Bedrock, exposes the read-only attribute `tools.agent_toolset_20260401.configs.web_fetch.url_sources.server_tool_results`. It states which of the web_search and web_fetch tools' results contribute URLs that may be fetched. When it has not been set, its value is null, and null allows both: URLs from web_search results and URLs from web_fetch results. Results from custom tools are a separate matter, covered by the sibling attribute `client_tool_results`.